**Questions and answers: who runs which Claude API skill when teams share one agent**

Anthropic's article "Building agents: When to fold subagents into your main agent loop," written by Diane Sarkis and dated October 22, 2026, describes an arrangement in which one small central team owns the system prompt and end-to-end quality, while individual teams own skills and tools.

**What tooling did the article point to?**
It said Anthropic had recently released Claude API skills able to help with most of the work of moving from several agents to a single agent loop. It listed `/claude-api build-eval`, `/claude-api prompt-audit`, `/claude-api hillclimb` and `/claude-api cost-optimize`.

**Who uses `/claude-api build-eval`?**
Both kinds of team can. It can help create the first end-to-end eval set, which the central team owns. It can also help create the small evals that a team ships alongside its own skill.

**What does `/claude-api prompt-audit` look for?**
It can flag instructions that were written for older models, whether they appear in prompts, skills or tool descriptions. Its proposed fixes take the form of a diff.

**Why run the audit on a system prompt?**
A rule added for an earlier model may now be making the agent slower or more rigid. The article suggests running the skill on system prompts to find such rules.

**Can individual teams audit their own material?**
Yes. Each team's DRI, the directly responsible individual who owns that team's skills, can run `/claude-api prompt-audit` on the team's skills and tool descriptions.